**Code review says my `messages` lack cache markers. Are they right?**

*Python SDK, Claude Opus 5.6, multi-turn chat:*

```python
client = anthropic.Anthropic()

response = client.messages.create(
    model="claude-opus-5-6",
    max_tokens=1024,
    cache_control={"type": "ephemeral"},
    system="You are a helpful assistant that remembers our conversation.",
    messages=[
        {"role": "user", "content": "I'm planning a trip to Lisbon."},
        {"role": "assistant", "content": "Great choice! What can I help with?"},
        {"role": "user", "content": "Where did I say I'm going?"},
    ],
)
```

Your call is complete. Passing `cache_control={"type": "ephemeral"}` straight to `client.messages.create` enables automatic prompt caching, and the system applies the breakpoint to the last cacheable block. Individual messages need no `cache_control` markers.

To see the response's usage, add `print(response.usage.model_dump_json())`. Minimum token thresholds still apply to caching, so test with a realistically long conversation. On Amazon Bedrock (`bedrock-runtime`), the top-level field returns a 400 error and block-level markers are needed.